A probabilist remembers a neat argument in an earlier version of the proof document, but it is gone from the current one. He wants to recover the older text.

Each refine step of the `siege` skill, in the math-proof Claude Code plugin, keeps a copy. The judge sub-agent is told first to save the incoming draft as `DIR/judge/{S}_previous_proof.md`, where DIR is the run directory and {S} is the step name. The steps are named refine_2, refine_3 and so on, so the draft that entered refine_2 is saved as `DIR/judge/refine_2_previous_proof.md`. The judge then rewrites `DIR/proof.md` in full. In the same step it also rewrites `DIR/notes.md`, its running notes, and replies in under 150 words.